Why would a job that fetched one page from the Compliance API Activity Feed be missing its most recent events? A request with `before_id` returns the page next to that cursor, and reaching the present can take several such requests in sequence. Whatever lies between the returned `first_id` and the current moment has not been read yet, and it waits for the loop to finish or run again. The signal to watch is `has_more`: treat `true` as not caught up, and persist the cursor only once the value is `false`.